The Feature Development Plugin (feature-dev), from Anthropic's claude-plugins-official repository, has three requirements listed in its README. Claude Code must be installed. The project must be a Git repository, which is needed for code review. The project must also have an existing codebase, since the plugin's workflow assumes that there is existing code to learn from.